US-only inference on Claude Models on Google Cloud (Anthropic managed) is a per-request choice, made with the `inference_geo` field:

```
inference_geo: "us"
```

Each request that should be US-only has to include it. The price multiplier is 1.1x, the same one the Claude API applies to US-only inference. The client's location setting, `ANTHROPIC_GOOGLE_CLOUD_LOCATION`, plays no part in this choice: it defaults to `global` and should be left there.